**I assumed cURL calls to the Claude Messages API always needed an API key. I've only signed in with the `ant` CLI. Can I still make a request?**

You can. The access token from your CLI sign-in works as a bearer token, and `ant auth print-credentials --access-token` prints it. Send it with the `content-type` and `anthropic-version` headers:

```bash
curl https://api.anthropic.com/v1/messages \
  -H "content-type: application/json" \
  -H "Authorization: Bearer $(ant auth print-credentials --access-token)" \
  -H "anthropic-version: 2026-10-21" \
  -d '{
    "model": "claude-opus-5-6",
    "max_tokens": 1024,
    "messages": [{"role": "user", "content": "Hello"}]
  }'
```

Two alternatives exist. A workload such as a CI job uses a token from Workload Identity Federation instead of the sign-in token. Anyone holding a Developer API key can send that key in place of the token.